**Does the policy go on the MCP server entry?**

*I tried to find a permission field in my `mcp_servers` item. Isn't that where the policy belongs?*

The policy goes in `tools`. Claude Managed Agents (beta) uses two linked pieces: the server is listed in `mcp_servers`, and an `mcp_toolset` entry in `tools` carries the policy. In Python:

```python
agent = client.beta.agents.create(
    name="Dev Assistant",
    model="claude-opus-5-6",
    mcp_servers=[
        {"type": "url", "name": "github", "url": "https://mcp.example.com/github"},
    ],
    tools=[
        {
            "type": "mcp_toolset",
            "mcp_server_name": "github",
            "default_config": {
                "permission_policy": {"type": "always_allow"},
            },
        },
    ],
)
```

The `mcp_server_name` value must match the `name` of a server in `mcp_servers`, which is `github` here. This example uses `always_allow`, which runs calls without a check, so copy that value only for an MCP server that you trust.